A long-running job tags thousands of product reviews using Claude in Microsoft Foundry. It fetches one Microsoft Entra ID token at startup, works for about an hour, and then every call returns `401 Unauthorized`.

Entra ID access tokens typically expire after 1 hour. When an application using Entra ID gets a `401 Unauthorized` from Foundry, the check is whether the token is valid and has not expired. The timing here points to expiry.

In the Python SDK, the `AnthropicFoundry` client accepts a token provider, so the job does not have to pass along one token string fetched at startup:

```python
from anthropic import AnthropicFoundry
from azure.identity import DefaultAzureCredential, get_bearer_token_provider

token_provider = get_bearer_token_provider(
    DefaultAzureCredential(), "https://ai.azure.com/.default"
)

client = AnthropicFoundry(
    resource="example-resource",  # your resource name
    azure_ad_token_provider=token_provider,
)
```

With direct HTTP requests, the job obtains a new token from Entra ID and sends it in the `Authorization: Bearer {TOKEN}` header.